A product analyst has been judging her entity extraction by skimming a few results and deciding they look fine. Her manager asks whether the cheaper model is good enough, and she has no number to give. The Claude Cookbook guide "Knowledge graph construction with Claude" teaches a measured approach: score the extraction with precision and recall against a gold set, a reference list of correct answers. Precision reflects how much of what was extracted is correct, and recall reflects how much of the reference was found. With those scores she can reason about the cost/quality tradeoff between Haiku and Sonnet. The guide, published March 23, 2026, assigns `claude-haiku-5-5` to high-volume extraction and `claude-sonnet-5-5` to entity resolution and summarization.